**Letting Claude run commands and edit files through my Go program** *First project with the Claude API. Do I have to design shell and file-editing tools from scratch, or does something exist?*

Two Anthropic-defined tools cover this: bash and text editor. Anthropic supplies the definitions, so declaring them in the Anthropic Go SDK takes one line each. Both are client-executed, which means that the work happens on your side. When Claude wants one of them, the response contains a `tool_use` block, and your application handles it locally by running the command or making the edit, then sends back a `tool_result`.

```go
Tools: []anthropic.ToolUnionParam{
    {OfBashTool20250124: &anthropic.ToolBash20250124Param{}},
    {OfTextEditor20250728: &anthropic.ToolTextEditor20250728Param{}},
},
```